**Q: Any way to get the lead to actually review a teammate's plan in Claude Code?**

Yes, for an in-process teammate, one that runs inside your main terminal instead of its own split pane. While that teammate is running, view its session and press `Shift+Tab` to put it in plan mode. For that run, the plan goes to the lead (the main session coordinating the team) for review, and Claude Code doesn't approve it automatically.

The lead then either approves the plan or sends it back to the teammate for revision. Keep in mind that the reviewer is the lead and not you: by default you aren't asked. Agent teams are experimental and need `CLAUDE_CODE_EXPERIMENTAL_AGENT_TEAMS=1`.